**Q: Do I have to rerun our quality eval after every preserved-thinking fix, or are some of them harmless?**

Most are behavior-preserving. Preserved thinking, on models such as Claude Fable 5.2, invalidates `thinking` blocks after an edit to earlier history, and the typical fix changes how the history is carried in Claude API requests without changing what the model is told. Three kinds of change are different and need your eval:

1. Replacing a compaction scheme.
2. Choosing to drop thinking at a boundary.
3. Changing what Claude is told or trusts, such as moving a file out of `system` or sending fewer reminders.

Locate your project's eval, test suite or outcome checks for model calls early so they are ready for those three.